Half the price of a standard API call is what Anthropic charges when queries to Claude are submitted in batches and processed asynchronously. The 50% saving applies on both sides of a request, to the tokens sent in and to the tokens generated. Anthropic ties the lower price to infrastructure cost savings that developers can benefit from by using the Message Batches API, introduced on October 8, 2024.